**Q: Got a `YUVRawDataI420*` from the Zoom Video SDK. How do I read the size and the pixel data?**

Use its five accessor methods. A `YUVRawDataI420` object is the YUV420 frame that the Zoom Video SDK passes to `onRawDataFrameReceived`, a callback of `IZoomVideoSDKRawDataPipeDelegate`. The Video SDK Linux guide in the Zoom plugin for Claude reads the dimensions with `GetStreamWidth()` and `GetStreamHeight()`, and the three buffers with `GetYBuffer()`, `GetUBuffer()` and `GetVBuffer()`:

```cpp
virtual void onRawDataFrameReceived(YUVRawDataI420* data) override {
    int width = data->GetStreamWidth();
    int height = data->GetStreamHeight();
    char* yBuffer = data->GetYBuffer();
    char* uBuffer = data->GetUBuffer();
    char* vBuffer = data->GetVBuffer();
}
```

The width and height are stored as `int` values, and the Y, U and V buffers are each retrieved separately as a `char*`.